A ticketing platform's dependency policy allows only stable library releases. In April 2025 its three teams each asked to add Anthropic's official client library for the Claude API, and the reviewer approved just one. A new hire reading the old decision wants to know why.

The release dates explain it:

| SDK | Beta | First stable release |
|---|---|---|
| Java | January 31, 2025 (from alpha) | March 31, 2025 |
| Go | March 31, 2025 (from alpha) | May 22, 2025 |
| Ruby | April 9, 2025 | May 21, 2025 |

In April 2025 only the Java SDK had reached its first stable release, while the Go and Ruby SDKs were in beta. The Ruby SDK turned stable on May 21, 2025 and the Go SDK one day later, so the two rejected requests would have met the policy from those dates.